Did someone outside the intended hands get the token that your MCP tunnel client reads at startup? In Claude Enterprise, that situation rules out the ordinary swap, where installs move to a new connect token one after another and an Owner revokes the old token at the end. It makes no difference whether the tunnel is still a research preview tunnel. In both cases, what you need is the procedure for responding to a leaked credential.